**Q: Writing error handling for Claude Tag domain entry calls. Can I treat every domain error as a 400?**

All but one. Domain errors in the Claude Tag API (beta, Claude Enterprise organizations only) come from requests that change a Bundle's domain entries, and they carry status `400`, with the single exception of `domain_already_exists`, which carries `409`. So `domain_read_only`, `domain_limit_exceeded` and `credential_host_restricted` on a domain entry all arrive as `400`.

Because several causes share that status, branch on `error.details.error_code` when the response includes it, and go by the status when it doesn't. One naming detail helps when you read logs: the error messages say "Bundle Domain" for a domain entry, as in "the Bundle Domain is read-only".